Code Review, the Team and Enterprise feature that has Claude review GitHub pull requests, chooses the Claude models that its reviews run on. Its admin settings don't offer a model choice. The control for making reviews more or less thorough is the review level, which can be Quick, Standard, or Deep, and a more thorough review costs more.